The launch directory, meaning the place where you run `claude`, determines three things in Claude Code:

- which files Claude can read and edit without an additional permission grant
- which CLAUDE.md files load into context at startup
- which project settings apply

Settings and instructions behave differently here. CLAUDE.md files from parent directories load at launch, but project settings in `.claude/settings.json` are not inherited from parent directories in that way.